After a deploy, a car-rental firm sees a new message once in the output of its Ruby damage-report worker and again and again in the log of its PHP website:

```text
Anthropic: ANTHROPIC_API_KEY and ANTHROPIC_AUTH_TOKEN are both set. Using ANTHROPIC_API_KEY.
```

The Anthropic PHP and Ruby SDKs for API version `2026-10-21` emit it when a Claude client is built with no credential argument and both variables are set. The client sends the key. PHP's `authToken` property is empty, and Ruby's `client.auth_token` is `nil`.

Both SDKs warn once per process. Ruby writes to standard error through `Kernel#warn`. PHP uses `error_log()`, and on a web server once per process means once per request, which explains the repetition. Unsetting the unused variable stops the message. If the token is the intended credential, `ANTHROPIC_API_KEY` is the one to unset.